**I'm comfortable running `/code-review --fix` because `/rewind` undoes anything Claude does. Right?**

Only when the review runs in the foreground. In a Claude Code terminal session, `/code-review` runs as a background subagent, and a background review makes its `--fix` edits outside your session's checkpoints, which are what `/rewind` restores from. After such a review, `/rewind` brings back only the files Claude had already edited in your conversation. Edits the review made to any other file remain in place, and you need git to revert them.

A foreground review is different: it edits your working tree during your own turn, so `/rewind` restores those edits as usual.